**Q: I'm about to let PR Steward handle Renovate pull requests. Our environment has a setup script that installs dependencies. Does that need a second look?**

It does. An environment's setup script can run on the pull request's branch before Claude Code launches. If your script installs the repository's dependencies, the updated dependency's code from the bot's pull request can run before PR Steward starts work at all.

Before you list `renovate[bot]` or another bot in `.claude/skills/steward/SKILL.md`, limit PR Steward's environment and its credentials to what it needs to build and test your code. Both are part of what a PR Steward session can reach, so review them alongside branches and workflow files.